One shared date formatter serves every report in a public aquarium's ticketing backend. Applied to Anthropic access events before hashing, it prints both timestamps with equal precision and a `+00:00` offset, and verification fails.

The simplest cure is to skip formatting. The Access Transparency transparency log, in beta on Claude Platform, takes the strings in a leaf (an event's hashed record) byte for byte from the Compliance API's Activity Feed. That covers `created_at`, `accessed_at` and `reason_code`.

When a timestamp has to be re-derived from another representation, it must reproduce the served text, which is RFC 3339 UTC ending in `Z`. The two fields follow separate precision rules:

* `created_at` has no fraction when its microseconds are zero and exactly six digits otherwise.
* `accessed_at` has zero, three, six or nine digits, whichever is shortest while preserving its nanoseconds exactly.

A fraction of 0.12 seconds thus renders as `.120000Z` in `created_at` and `.120Z` in `accessed_at`.